TLS in a Claude Enterprise MCP tunnel covers the stretch from Anthropic to the proxy, `mcp-proxy`, and it does so for each request. What happens after the proxy depends on the route, the entry that points to a Model Context Protocol (MCP) server's internal HTTP or HTTPS URL. When that URL starts with `http://`, traffic from the proxy to the server is unencrypted.